Halfway through a sentence, the grant proposal ends. A nonprofit's writing assistant had sent Claude Haiku 4.5 a large pile of background material with a generous `max_tokens`, and no error came back, so the developer is puzzled. On Claude 4.5 models and newer, the Claude API accepts a request even when input tokens plus `max_tokens` add up to more than the context window. Should generation then run into the window limit, it halts, and the response carries:

```
stop_reason: "model_context_window_exceeded"
```

The assistant should read `stop_reason` and treat this value as a sign that the draft was cut off for lack of room. Two exceptions apply. Input that alone exceeds the window gets a 400 `invalid_request_error` on every model, and models earlier than Claude 4.5 return a validation error for the oversized sum unless a beta header opts them in.